`fetch_entra_token()` returns an Azure managed identity token for the Anthropic Python SDK. It calls `IDENTITY_ENDPOINT` when that variable is set and the Instance Metadata Service otherwise, with `timeout=5` on both requests, checks the status and extracts `access_token`. Pass the function itself, uncalled: `WorkloadIdentityCredentials(identity_token_provider=fetch_entra_token, ...)`.

```python
import os

import requests

AUDIENCE = "api://<APP_ID>"


def fetch_entra_token() -> str:
    if endpoint := os.environ.get("IDENTITY_ENDPOINT"):
        response = requests.get(
            endpoint,
            headers={"X-IDENTITY-HEADER": os.environ["IDENTITY_HEADER"]},
            params={"api-version": "2019-08-01", "resource": AUDIENCE},
            timeout=5,
        )
    else:
        response = requests.get(
            "http://169.254.169.254/metadata/identity/oauth2/token",
            headers={"Metadata": "true"},
            params={"api-version": "2018-02-01", "resource": AUDIENCE},
            timeout=5,
        )
    response.raise_for_status()
    return response.json()["access_token"]
```